On his first week at a fitness startup, a junior engineer declares all his variables at the top of the file for a live workout class page. The object he needs for turning on the camera and microphone comes back empty.

In the Zoom Video SDK for Web, `client.getMediaStream()` only works once `await client.join(...)` has completed. Called earlier, it returns undefined. The Zoom plugin's video-sdk/web skill, part of Anthropic's knowledge-work-plugins repository, names this the #1 issue that causes video or audio to fail. The fix is to swap the two lines so that the join finishes first.

```javascript
// WRONG
const stream = client.getMediaStream();  // undefined!
await client.join(...);

// CORRECT
await client.join(...);
const stream = client.getMediaStream();  // Works
```